Rosa builds websites over a slow rural connection. The first time she starts Claude Code with a new stdio MCP server, a local program that adds tools, the connection times out at startup.

The server took longer than Claude Code's startup timeout allows. A first run can be slow because `npx` has to download the package. The `MCP_TIMEOUT` environment variable raises the limit, and its value is in milliseconds, so `120000` allows two minutes:

```bash
MCP_TIMEOUT=120000 claude
```

PowerShell users set the variable ahead of the command on the same line:

```powershell
$env:MCP_TIMEOUT = "120000"; claude
```

An exception applies to HTTP servers: before v2.1.299, some connections to HTTP servers that were up timed out whatever `MCP_TIMEOUT` said, and updating Claude Code is the remedy for those.